Ski resorts publish their trail maps as PDF links, and a winter travel site wants Claude to process them in bulk. The developer's current routine saves each map to a temporary folder, encodes it with a shell command and pastes the output into Python.

One Python expression replaces those steps when preparing a remote PDF for the Message Batches API, which processes many PDFs in one asynchronous request. `httpx2.get` downloads the file with `follow_redirects=True`, `base64.standard_b64encode` encodes the content, and `.decode("utf-8")` produces a string. With `pdf_url` holding the map's address:

```python
import base64
import httpx2

pdf_data = base64.standard_b64encode(
    httpx2.get(pdf_url, follow_redirects=True).content
).decode("utf-8")

document_block = {
    "type": "document",
    "source": {
        "type": "base64",
        "media_type": "application/pdf",
        "data": pdf_data,
    },
}
```

The string belongs in the `data` field of the document's `source`. That block then goes into the user message of an entry passed to `client.messages.batches.create`, and no local file is needed.